**What should my before-and-after test measure?**

*Planning an A/B test of programmatic tool calling. Which metric, and which switch do I flip?*

Measure billed input tokens, and flip `allowed_callers`. On the Claude API, that field on a tool definition controls who may call the tool. Listing a code execution tool version (`code_execution_20260120` or later) enables calls from Claude's code:

```json
"allowed_callers": ["code_execution_20260120"]
```

Omitting the field keeps the tool direct-only. Run a representative sample of your own traffic both ways, with and without `allowed_callers`, and compare the billed input tokens before you enable the feature broadly.

The sample has to resemble real usage because actual savings vary with workload shape. Fan-out jobs with large results tend to gain, while a few small sequential calls may not.